`claude_chat_viewed` is an activity type in the Claude Compliance API feed, available through `GET /v1/compliance/activities`. It records that a user viewed a Claude.ai chat conversation. `claude_chat_id` is the conversation that was viewed, for example "claude_chat_01Ab...". `claude_project_id` is the project the chat belongs to, if any, for example "claude_proj_01Ab..."; this second field is optional and can be null.

```json
{
  "type": "claude_chat_viewed",
  "claude_chat_id": "claude_chat_01Ab...",
  "claude_project_id": "claude_proj_01Ab..."
}
```